**`stop_reason` as the refusal test on the Claude API**

`stop_reason` is the field that identifies a Claude API refusal: the response has status 200 and the value `"refusal"`. Detection code should rely on it instead of on `content`, `category`, or `explanation`. The last two, which live in `stop_details`, are both `null` whenever the refusal matches no named category, and that `null` is final, not a placeholder. This excerpt is a real refusal:

```json
{
  "stop_reason": "refusal",
  "stop_details": { "category": null, "explanation": null }
}
```